Errored tool calls, no change at all, and a 400 can all result from the same stop request in a Claude Managed Agents (beta) multiagent session. The first means the child thread was waiting in `requires_action`. The second means the thread had already gone idle with `end_turn` or `budget_reached`, and the third means it was terminated. The event behind all three is `user.interrupt`. Workflow run threads are governed by separate dynamic-workflow rules, and on a self-hosted environment the event re-queues work that a worker failed while the session sat `idle`.